**How to create a Zoom meeting server-to-server, following the Zoom plugin's Node.js example**

The REST + webhooks chaining guide in the partner-built Zoom plugin (Anthropic's knowledge-work-plugins repository) puts an Orchestrator API between the caller and Zoom. The orchestrator uses an OAuth token manager, a REST API worker for creating and updating meetings, and persistence for meeting state and idempotency keys, and it hands the caller an immediate REST result. These steps cover the token and the creation call.

**1. Request an access token.** POST to `https://zoom.us/oauth/token` with `grant_type=account_credentials` and your `account_id` as query parameters. Authenticate with a Basic header made from the base64 encoding of client ID and secret, joined by a colon.

```js
const params = new URLSearchParams({
  grant_type: 'account_credentials',
  account_id: process.env.ZOOM_ACCOUNT_ID,
});
const basic = Buffer.from(`${process.env.ZOOM_CLIENT_ID}:${process.env.ZOOM_CLIENT_SECRET}`).toString('base64');
const res = await fetch(`https://zoom.us/oauth/token?${params}`, {
  method: 'POST',
  headers: { Authorization: `Basic ${basic}` },
});
```

**2. Cache the token in memory.** Set its expiry to the current time plus `expires_in * 1000` milliseconds. Reuse it until 60 seconds before that moment, then fetch a fresh one.

**3. Set `ZOOM_HOST_USER_ID`.** Server-to-server (S2S) meeting creation requires it. When the variable is missing, the example's `/api/meetings` endpoint responds 500 with the error `missing_host_user_id`.

**4. Create the meeting.** POST JSON with a Bearer token to `https://api.zoom.us/v2/users/{hostUserId}/meetings`:

```js
const body = {
  topic: req.body.topic || 'Auto Meeting',
  type: 2,
  start_time: req.body.start_time,
  duration: req.body.duration || 30,
  timezone: req.body.timezone || 'UTC',
};
```

Duration falls back to 30 and the timezone to `UTC` when the caller omits them.